**What to press once text is selected in Claude Code's vim mode**

Making a visual selection uppercase in Claude Code's vim mode takes `U`; lowercase takes `u`, and flipping the case takes `~`. To overwrite the selection with the register's contents, either `p` or `P` works, and to turn each selected character into a dash, type `r-`. Removal is `d` or `x`, copying is `y`, and changing is `c` or `s`. Selected lines are merged with `J`, indented with `>` and dedented with `<`. Exchanging the cursor and the anchor is `o`, and a text object like `iw` or `i"` selects that object.